**Bundled slash commands added to Claude Code on February 28, 2026**

Claude Code's set of bundled slash commands grew by two on February 28, 2026, the date of release 2.1.63. A user on an earlier version would not have had them, since 2.1.63 was the version that first included them. The pair of commands that shipped in that release were named `/simplify` and `/batch`.